**`./workshop demo`**

The command `./workshop demo` starts the guided demo in Anthropic's Agent SDK workshop (`anthropics/agent-sdk-workshop`). It is run from the root of the repository:

```
./workshop demo
```

The command is the first step of a loop. After it runs, the learner reads the output, opens the Python file `config.py`, flips the next switch, and runs the command again. Four runs cover the demo's stages, numbered 0 through 3.